How much extra does the top model buy for an agent that writes integrations for a point-of-sale app? Its developer wants a comparison in which both Claude models run at the same setting, so that only the model differs.

Anthropic's internal agentic-coding benchmark offers one, with both models at `medium` effort, the level on the setting that trades cost for intelligence. Claude Fable 5.2 scored 88.9% in a single run, at $1.34 USD per attempt. Claude Opus 5.5 scored 86.6% at $0.84 USD per attempt, and `medium` is Opus 5.5's default. These costs are per attempt, so failed attempts are not yet folded into a price per success. The developer should run both models on real integration requests and compare cost per completed task, after checking Fable 5.2's data retention requirements.